# Team style guide: types and exceptions for Claude API code in TypeScript

These conventions apply to any module that imports `@anthropic-ai/sdk`, the TypeScript SDK for the Claude API.

**Rule 1: Take data shapes from the SDK.** An entry in a conversation is an `Anthropic.MessageParam`, a message object is an `Anthropic.Message`, and a tool is an `Anthropic.Tool`. The SDK's types are intended for all API data structures, so a local `interface ChatTurn { role: string; content: string }` is a duplicate and gets deleted.

**Rule 2: Recognize a failure by its class.** The SDK throws typed exceptions, reachable as properties of the default `Anthropic` import. Test them with `instanceof` inside `catch`. Searching `error.message` for a phrase is never an acceptable way to decide what went wrong.

**Rule 3: Put the base class last.** Every exception class extends `Anthropic.APIError`, so an `instanceof Anthropic.APIError` test is also true for each specific error. Placed first, it leaves the narrower branches unreachable. Order the chain from most specific to least specific.

**Rule 4: Log `status` in the fallback branch.** `Anthropic.APIError` carries a typed `status` field, which belongs in the generic log line.

A function that follows all four rules:

```typescript
import Anthropic from "@anthropic-ai/sdk";

const client = new Anthropic();

async function send(messages: Anthropic.MessageParam[]) {
  try {
    return await client.messages.create({
      model: "claude-opus-5-6",
      max_tokens: 16000,
      messages,
    });
  } catch (error) {
    if (error instanceof Anthropic.BadRequestError) {
      console.error("Bad request:", error.message);
    } else if (error instanceof Anthropic.AuthenticationError) {
      console.error("Invalid API key");
    } else if (error instanceof Anthropic.RateLimitError) {
      console.error("Rate limited - retry later");
    } else if (error instanceof Anthropic.APIError) {
      console.error(`API error ${error.status}:`, error.message);
    }
  }
}
```